Seventeen models let a Messages API request select its inference geography on Claude Models on Google Cloud (Anthropic managed). Six are Claude Opus versions (4.6, 4.7, 4.8, 5, 5.5, 5.6) and four are Claude Sonnet versions (4.6, 5, 5.5, 5.6). Claude Fable and Claude Mythos contribute three each, at versions 5, 5.1 and 5.2, and the last is Claude Haiku 5.5. The capability is data residency, applied with the `inference_geo` parameter.